**Reading the organization's request ceilings from code**

Before a holiday sale, Mei, a backend engineer at an online shop, wants to know how much traffic her company's Anthropic organization is allowed to send. Her current method is a set of numbers someone pasted into a wiki months ago.

She can fetch the organization's rate limits directly with the Anthropic TypeScript SDK. The call is `client.organization.rateLimits.list({ ...params })`, which sends GET /v1/organizations/rate_limits and returns an `OrganizationRateLimitsPageCursor`, a page of results. `list` is the only method on `client.organization.rateLimits`, so this resource lets her read the organization's limits but offers no call to retrieve a single one, create one or update one.

```ts
// client is the Anthropic SDK client; params holds the request parameters
const limits = await client.organization.rateLimits.list({ ...params });
// limits: OrganizationRateLimitsPageCursor
```